An onboarding script for a parking-permit assistant calls an `add` method on the organization's people list, by analogy with code that already puts colleagues into individual workspaces. The Python developer cannot find that method.

In the Admin API, `add` is listed for workspace members and not for organization members. Invitations to the organization are a resource of their own:

| Python accessor | Manages | Methods |
| --- | --- | --- |
| `client.beta.organization.users` | Organization members | `list`, `update`, `remove` |
| `client.beta.organization.invites` | Organization invites | `create`, `list`, `delete` |
| `client.beta.organization.workspaces.members` | Members of one workspace | `add`, `list`, `update`, `remove` |

To invite a newcomer to the Anthropic organization, the script calls `invites.create`. To place someone in a particular workspace, it calls `workspaces.members.add`. The verbs for undoing differ too: invites use `delete`, and both kinds of member use `remove`. These accessors are in SDK releases from August 26, 2026 on.